**`claude agents --allow-dangerously-skip-permissions`**

`--allow-dangerously-skip-permissions` on `claude agents` makes `bypassPermissions` available in the `Shift+Tab` cycle of each session you dispatch from Claude Code's agent view (research preview), without starting those sessions in that mode. Passing the flag shows the bypass disclaimer, and the mode joins the cycle once you accept. `bypassPermissions` lets a session you aren't watching act without approval. The flag matches the top-level CLI flag of the same name.

```bash
claude agents --allow-dangerously-skip-permissions
```